**Q: Before I try Claude for Financial Advisors, can you tell me which vendors it connects to?**

The README for Anthropic's Claude for Financial Advisors plugin lists 23 connectors, which are links between Claude and third-party systems: 55ip, Addepar, BlackRock, Black Diamond, CAIS, Capital Group, Conquest Planning, Envestnet Tamarac, FINNY, Flourish Financial, Franklin Templeton, iCapital, Invesco, Jump, MoneyGuide, MSCI, Nevis, Orion Advisor Solutions, Schwab, Vanguard, Wealthbox, Wealth.com and Zocks. These join other connectors already available in Claude, including Microsoft 365, Salesforce, Box, FactSet, S&P Global and Morningstar.